**Q: My setup script may run `claude plugin install` twice for the same plugin. Does the second run count as a failure? And what if someone answers no to the prompt?**

A repeat install at the same scope is not a failure. Claude Code prints a line like `Plugin "formatter@my-marketplace" is already installed (scope: project)` and exits `0`.

Declining the `Run this command now? [y/N]` prompt is different, and the exit code is `1`. The text depends on why the prompt appeared:

- For a plugin whose marketplace entry runs a command to install it, declining prints `Aborted.`
- For an entry that sets a `headersHelper` for the download, declining prints `Aborted — the command was not run.` The same message and exit code appear when that prompt can't be confirmed without a TTY.